**Who should hold back a deploy that awaits a check?**

If a deploy may only go ahead after a check passes, something has to stop it until then, and that something should not be Claude's interpretation of a tool result. With async tools on the Claude API, where a result can turn up long after its call, fake text can pass for the real answer. The responsibility therefore belongs to your application's own code, the primary protection for risky steps. The same holds for refunds and payments that wait on an approval.